The `dsar-response` skill in Anthropic's privacy-legal plugin (claude-for-legal repository) gives one rule for how hard to check a requester's identity: "Calibrate to risk." It names a cost on each side. Over-verifying turns the process for a Data Subject Access Request (DSAR) into a barrier, which the skill calls a "bad look with regulators." Under-verifying risks handing someone else's data to a fraudster.